**Does this GKE cluster need a sandbox migration?**

Answering takes a look at the cluster and a look at each install of the sandbox chart. On the cluster, read which versions the Agent Sandbox custom resource definitions have stored. For each self-hosted Claude Managed Agents environment, run `helm get manifest cma --namespace cma` with that environment's release name and namespace, then find the API version on `SandboxTemplate`. Google Kubernetes Engine (GKE) swaps the add-on's older API for `v1beta1` through automatic upgrades, so a single hit is enough to require the move. The value that counts as a hit is `v1alpha1`.